For Claude Desktop on third-party (3P) to read the status of a Code session's Gerrit change on a `googlesource.com` host, the review host `<name>-review.googlesource.com` must be allowed by `allowedEgressHosts`, the egress allowlist. No sign-in is used for the read. It belongs to the app's pull request status reads, which Claude Desktop performs itself and which also include pull requests and GitLab merge requests.